The contiguous-window rule of preserved thinking on the Claude API governs which `thinking` blocks may be dropped from replayed turns. It applies to Claude Fable 5.2, Claude Mythos 5.2, Claude Fable 5.1, Claude Mythos 5.1, Opus 5.5+, Sonnet 5.5+ and Claude Haiku 5.5. The blocks that remain must be an unbroken run of the original sequence. Dropping from the front, from the back, or from both ends is allowed. Removing a block from the middle, or reordering blocks, fails the block after the gap.